# Glossary of terms for Claude structured outputs

**Structured outputs.** Two Claude API features that make Claude follow a schema: JSON outputs and strict tool use.

**JSON outputs.** The feature that sets the format of Claude's response. When streamed, the JSON is delivered one key and value at a time, in pieces whose size might change.

**Strict tool use.** Setting `strict: true` on a tool to guarantee schema validation on tool names and inputs. Streamed strict inputs have two possible patterns: one parameter at a time, or everything together at the end of the call.

**`output_config.format`.** The request field that holds the schema for JSON outputs. No beta header is needed.

**`output_format`.** The deprecated beta field that `output_config.format` replaces. The API answers with a 400 error if a request sends this field without the `structured-outputs-2025-11-13` beta header.

**Grammar.** The compiled form of a JSON schema. Strict tool use goes through the same grammar pipeline as JSON outputs.

**Schema cache.** Temporary storage kept for optimization, separate from message content, lasting up to 24 hours from the schema's last use. Cached schemas lack the protections that prompts and responses get for protected health information (PHI), so PHI must stay out of schema definitions.

**Token counting.** A feature compatible with structured outputs. It counts tokens without compiling the schema.

**Zero data retention (ZDR).** Structured outputs requests to `/v1/messages`, strict tool use included, are eligible on a qualified basis: the schema is cached as described above, and restrictions apply to Covered Models. Prompts and responses are not retained beyond the API response, except when a model has its own data retention requirements or when retention is needed to comply with law or combat misuse.